**Q: A coworker told me the "AI Capabilities and Limitations" course on Claude Academy is just one explanatory lesson after another. What does it actually cover, and is there anything where I try the ideas myself?**

Your coworker left out half of the core material. The middle of "AI Capabilities and Limitations" is built from four topic sections: Next Token Prediction, Knowledge, Working Memory and Steerability, in that order. Every one of the four holds two lessons. The first carries the topic's own name, and the second is a "Try It Out" lesson on the same topic. The Working Memory section, for example, contains "Working Memory" followed by "Try It Out: Working Memory", and the Steerability section contains "Steerability" followed by "Try It Out: Steerability".